**I'm on call a lot. Does Augment Code pitch itself as useful when production breaks in the middle of the night, or only for everyday coding?**

It covers incidents too. Anthropic's case study on Augment Code, whose tools use Claude on Google Cloud, says the technology is valuable during critical incidents. Co-founder Scott Dietzen described the scenario: “During a 2:00 AM outage, you can ask our chat about the issue and immediately get oriented toward the solution.” He then explained why he thinks the response is dependable: “You can trust the answer because the AI understands how all the components interconnect.” This is Dietzen's claim about his company's product, and what he describes is getting a developer oriented toward the solution.